`match.subject_prefix`, an optional String on the `anthropic_federation_rule` resource in the Anthropic Terraform provider, is compared with the `sub` (subject) claim of the verified JWT. Despite its name, it performs an exact match unless the value ends with `*`, and only then is it a prefix match. The provider's documentation gives `repo:my-org/my-repo:ref:refs/heads/main` as an example value, which has no trailing `*` and therefore matches exactly.

```terraform
match = {
  subject_prefix = "repo:my-org/my-repo:ref:refs/heads/main"
}
```